The Hevy listing in the Claude marketplace, at claude.com/marketplace/plugins/hevy, connects Claude to Hevy, a mobile app for tracking gym workouts. With Hevy in Claude, a user can ask Claude to build workout routines and training programs and save them directly to the user's Hevy account. The listing gives this example prompt: "Build me a 4-day split to get jacked this summer in Hevy".